`voyage-4-large` delivers the best general-purpose and multilingual retrieval quality among Voyage AI by MongoDB's text embedding models, while `voyage-4` balances quality and efficiency for the same kind of retrieval. The `-lite` suffix marks the models optimized for latency and cost. For embeddings that model is `voyage-4-lite`; for reranking, which orders documents by relevance to a query, it is `rerank-3-lite`. Developers can pair any of these with Claude, as Anthropic offers no embedding model.